**Timeline of a Zoom Video SDK Bot on Linux, from Launch to Exit**

The partner-built Zoom plugin in anthropics/knowledge-work-plugins contains a complete C++ bot example for the Zoom Video SDK on Linux. Its run can be followed stage by stage.

**Creation.** `main` obtains the SDK object with `CreateZoomVideoSDKObj()`.

**Initialization.** It calls `sdk->initialize(init_params)`, where the parameters set `domain = "https://zoom.us"`, `enableLog`, `logFilePrefix` and the heap memory modes.

**Registration.** The call `sdk->addListener(new BotDelegate())` registers the delegate, the object whose callbacks receive SDK events.

**Joining.** A session context names the session, the user and a JWT token, connects unmuted audio and leaves local video off. For headless operation, a virtual speaker is set before `joinSession` is called.

```cpp
ZoomVideoSDKSessionContext ctx;
ctx.sessionName = "my-session";
ctx.userName = "Linux Bot";
ctx.token = "jwt-token";
ctx.audioOption.connect = true;
ctx.audioOption.mute = false;
ctx.videoOption.localVideoOn = false;
ctx.virtualAudioSpeaker = new VirtualSpeaker();
IZoomVideoSDKSession* session = sdk->joinSession(ctx);
```

**On joining.** In `onSessionJoin`, the delegate fetches the audio helper through `getAudioHelper()`, calls `startAudio()`, and calls `subscribe()` for raw audio callbacks.

**As users arrive.** `onUserJoin` walks the `IVideoSDKVector<IZoomVideoSDKUser*>` using `GetCount()` and `GetItem(i)`. For each user it gets the pipe from `GetVideoPipe()` and calls `subscribe(ZoomVideoSDKResolution_720P, videoDelegate)` on it.

**As audio arrives.** `onMixedAudioRawDataReceived(AudioRawData* data)` reads the data with `GetBuffer()`, `GetBufferLen()` and `GetSampleRate()`.

**Waiting and exit.** After the join call, `main` loops with a sleep of 100 milliseconds per iteration. Once the loop ends, three cleanup calls run in this order:

```cpp
sdk->leaveSession(false);
sdk->cleanup();
DestroyZoomVideoSDKObj();
```